Reconciling invoices for a customer-interview analysis tool, an engineer cannot make the numbers match on turns where the conversation was summarized. Her spreadsheet applies a single rate to the whole turn.

Such a turn has two parts to price. With compaction at a token threshold on the Messages API, the model writes a summary of the long prompt and also produces a reply. In Anthropic's October 21, 2026 test on Claude Haiku 5.5, the summary and the reply are each priced by the size of their own prompt.

This matters because Claude Haiku 5.5 uses long context prices for prompts over 100,000 tokens. At the default 150,000-token trigger, all 3 summaries per session in that test had prompts above the line. The spreadsheet needs separate rows, choosing the summary's tier from the summary's prompt and the reply's tier from the reply's prompt.